troubleshooting-connection is the component of the Wingspan plugin for Claude that diagnoses Wingspan connection and permission problems. Its description says to use it in cases such as a Wingspan tool returning an authentication or permission error, or the tools reporting nothing at all.